# How to send a raw JSON schema with the Claude Java SDK

Structured outputs on the Claude API makes the response follow a JSON schema that travels with the request. A raw schema is one supplied as plain JSON data, which suits schemas that come from a file, an OpenAPI spec or runtime code. These steps use the Java SDK and Claude Opus 5.6 (`Model.CLAUDE_OPUS_5_6`).

**Step 1: build the schema.** Start from `JsonOutputFormat.Schema.builder()`. Every top-level schema key is added through `putAdditionalProperty`, with the value wrapped in `JsonValue.from(...)`. Each object in the schema needs `additionalProperties` set to `false`.

```java
Map<String, Object> properties = new LinkedHashMap<>();
properties.put("name", Map.of("type", "string"));
properties.put("email", Map.of("type", "string"));

JsonOutputFormat.Schema schema = JsonOutputFormat.Schema.builder()
    .putAdditionalProperty("type", JsonValue.from("object"))
    .putAdditionalProperty("properties", JsonValue.from(properties))
    .putAdditionalProperty("required", JsonValue.from(List.of("name", "email")))
    .putAdditionalProperty("additionalProperties", JsonValue.from(false))
    .build();
```

**Step 2: attach it to the request.** The schema goes inside a `JsonOutputFormat`, the format goes inside an `OutputConfig`, and the config is handed to `outputConfig(...)` on the `MessageCreateParams` builder.

```java
OutputConfig outputConfig = OutputConfig.builder()
    .format(JsonOutputFormat.builder().schema(schema).build())
    .build();

MessageCreateParams createParams = MessageCreateParams.builder()
    .model(Model.CLAUDE_OPUS_5_6)
    .maxTokens(1024)
    .outputConfig(outputConfig)
    .addUserMessage("Extract the contact: John Smith (john@example.com)")
    .build();
```

**Step 3: send it and read the JSON.** Call `client.messages().create(createParams)`. The JSON arrives as a string in a text content block, so stream the content, flat-map to the text blocks and take the first one. Jackson's `ObjectMapper.readTree` then turns the string into a `JsonNode`.

```java
AnthropicClient client = AnthropicOkHttpClient.fromEnv();

String json = client.messages().create(createParams).content().stream()
    .flatMap(contentBlock -> contentBlock.text().stream())
    .findFirst()
    .orElseThrow()
    .text();

JsonNode contact = new ObjectMapper().readTree(json);
IO.println(contact);
```

`JsonValue` comes from `com.anthropic.core`. `JsonOutputFormat` and `OutputConfig` come from `com.anthropic.models.messages`.